**Catching blocking and sequential code with a Claude Code command**

To have Claude flag code that waits or runs step by step when it need not, a review prompt can name the patterns. Synchronous file operations, unoptimized worker thread usage, missing `Promise.all()` or concurrent execution patterns, sequential operations that could run in parallel, and blocking I/O operations that should be async are five of them. Anthropic grouped these under "Async & Concurrency" in a sample Claude Code slash command shown in its guide to CLAUDE.md files, and that command file is `performance-optimization.md`.